**How the flashcards skill links to outline-builder and bar-prep-questions**

The flashcards skill in the law-student plugin of Anthropic's claude-for-legal repository connects to two skills besides socratic-drill. The first is outline-builder: after an outline is built or extended, Claude is to offer to generate flashcards from the new material. The second is bar-prep-questions: bar prep subjects that have poor flashcard stats carry more weight in MBE drilling.